A backend engineer at an interior-design proposal service is filling in an alert table for a scheduled account check. She has one row so far, for outright rejection, and wants to know what else should trigger action.

For customers marked for zero data retention (ZDR) on Claude Platform, the check reads `programs.efs.status`, a field shared with Enterprise Frontier Safeguards (EFS). Three results mean that ZDR must stop:

- The status is `rejected`.
- The status is `pending` after it was `active`.
- The status is `active`, but the `data_retention_exemption` feature stays `inactive` for more than a few minutes.

Stopping ZDR means moving the customer's requests for models under the platform's ZDR terms to 30-day retention. The second row depends on an earlier status and the third on elapsed time, so one reading can't detect either. Anthropic can also tell the platform to stop, because the status doesn't show every refusal.